**`disableSkillShellExecution`**

`disableSkillShellExecution` is a Claude Code setting that stops skills and custom commands from running inline shell. It applies to both kinds of content, not to skills alone. The key's scope is `Any file`: it can be placed in `~/.claude/settings.json`, `.claude/settings.json`, `.claude/settings.local.json`, or the managed settings an organization deploys.